**Am I right that the agent in Pendo's Novus sees real usage data as well as the source code when it looks for a fix?**

That's right. Zain Lakhani, Pendo's Chief AI Officer, said that every time the agent runs on top of a customer's codebase, Pendo gives it MCP tools, which let it talk to the underlying Novus data. In his example, an agent looking at the checkout page also knows that the page gets a thousand clicks a day while funnel conversion to order confirmation is only 3%. The agent examines the click data, the session replays and the funnel metrics, then reviews the code files between those funnel steps to find fixes. Novus runs on Claude Managed Agents.